Mutiny, a startup whose AI agents generate branded sales assets, made Claude Opus its default model in late January 2026. Since that change, according to Anthropic's case study on the company, Mutiny measured a 3x improvement in design satisfaction. The figure is Mutiny's own measurement and comes from in-app user feedback, specifically the asset quality ratings that users give inside the product.